**Q: Every morning I retype the same long instructions into agent view. Is there a shortcut? Also, some slash commands just give me `isn't available in agent view`.**

Package those instructions as a skill. In Claude Code's agent view (`claude agents`, research preview), skills, your own commands, and prompt-expanding built-ins such as `/init` are sent to a new background session as its first prompt. Typing `/` suggests them, so you can start the same workflow each day without retyping.

The hint `isn't available in agent view` means the built-in command you entered didn't run. Attach to a session by pressing `Enter` on its row, then enter the command there. What you typed stays in the input next to the hint, so you can edit it.